Grant applications at a nonprofit are drafted by one Claude Managed Agents agent, and glue scripts shuttle its work to helper agents. The developer wants the agent itself to delegate, launch workflow runs and ask another model for a second opinion.

In the Anthropic Terraform provider, the `multiagent` argument of `anthropic_beta_agent` (a beta API resource) covers all three. It takes an object with exactly one key, a dated type name. The type `multiagent_20261001` lets an agent hand work to subagents, start workflow runs and consult an advisor model. Its settings, `subagents`, `workflows` and `advisor`, go inside the `multiagent_20261001` object, not directly under `multiagent`.

This example enables delegation to a researcher agent:

```hcl
multiagent = {
  multiagent_20261001 = {
    subagents = {
      enabled = {
        predefined_agents = [
          { agent = { id = anthropic_beta_agent.researcher.id } }
        ]
      }
    }
  }
}
```

The `workflows` and `advisor` settings sit beside `subagents`.